**Fake citations, invented statistics and wrong facts**

A reference to a research paper that was never written, a statistic with no real origin, and an incorrect claim about an actual person or event all belong to one category of AI error. In each case the model has produced content that isn't true and offered it as an answer. Anthropic calls these errors hallucinations, and any of the three can appear in a response from an AI assistant such as Claude.